A record label intern opens the written statement that accompanies some album artwork and sees no mention of the band or the album. He asks whether something was left out by mistake.

If the work was made with the canvas-design skill from Anthropic's anthropics/skills repository, the omission is intended. The skill has Claude write a design philosophy, a description of an aesthetic movement, before making the art. Its instruction reads: "Keep the design philosophy generic without mentioning the intention of the art, as if it can be used wherever."

The skill also fixes the form of this document. It should be 4-6 paragraphs long, filled with poetic design philosophy that brings together the core vision, and it should avoid repeating the same points. Claude outputs it as a .md file.